**The `upstream` key: one block for all routes**

`upstream` is the parent key behind proxy setting names such as `upstream.allowed_ips` in a Claude Enterprise MCP tunnel. Each dot in those names marks a level of nesting, so `upstream.tls.include_system_cas` is written as:

```yaml
upstream:
  tls:
    include_system_cas: true
```

If the configuration has an `upstream` key already, new settings go under that one. Proxy settings are common to all routes, which means an edit made for one MCP server has to retain whatever the other servers need.